When an individual asks an organization for a copy of their data, or asks for it to be deleted, ported or corrected, someone has to confirm who is asking, search each system, weigh exemptions, and write an acknowledgment and then a substantive answer. For these Data Subject Access Requests (DSARs) and related requests, Anthropic's anthropics/claude-for-legal repository on GitHub supplies a skill called dsar-response, which sits inside privacy-legal, the Privacy Counsel Plugin.